The review-reputation skill in Anthropic's Small Business plugin sets a length limit for the public replies that Claude drafts to customer reviews: under 60 words. Its response-patterns reference puts the limit in bold near the top, ahead of the separate patterns for negative, positive, mixed and unfair reviews. The justification concerns how length is perceived: "A long reply reads as arguing, whatever it says."